After following a link from a gardening forum, Helen lands on a Claude approval page for an app whose name means nothing to her. She wonders whether Anthropic runs it, since Claude's login is involved.

This page is part of Sign in with Claude, the beta feature for using a Claude account to log in to other apps. Anthropic doesn't manage those apps. Before approving, Helen should check the app's name and web address, and keep in mind that the app's own terms and privacy policy apply to whatever she shares.

Since she doesn't recognize or trust this one, she should click "Decline." Had she already approved it and found it in her list of external apps, she would unlink it: in Claude, under Settings > Account, in "External apps you signed in to with Claude."